**Q: Our VIP and general admission tickets are just variants of one event in Claude Commerce Agents, right? And what about one item from several sellers?**

Not if the tiers have their own sections and fees. In Anthropic's anthropics/commerce-agents repository, siblings that differ in more than their option values are not variants. Ticket tiers like those, or plan tiers with their own allowances, stay as separate records grouped by an attribute, which is how the entertainment example handles them.

One product sold by several sellers at different prices is not a set of variants either. A record has one price, so your backend either returns the offer you would sell or lists each offer as its own record.